On her second day at a company that makes a board-game rules helper, a junior engineer is handed a ticket: "Decide whether we want an alias or a pinned snapshot." All she sees in the settings file is `claude-opus-5-5`, and she is about to guess what the two terms mean from the shape of that string.

Guessing is unnecessary. The Claude Platform docs have a page titled "Model IDs and versioning" that explains how model IDs, aliases and pinned snapshots work. It lives at https://platform.claude.com/docs/en/about-claude/models/model-ids-and-versions.

A model ID is the string that identifies a model on a given platform. For Claude Opus 5.5 it is `claude-opus-5-5` on the Claude API and `anthropic.claude-opus-5-5` on Amazon Bedrock. Reading that page first lets her answer the ticket with Anthropic's own explanation of aliases and pinned snapshots.